**Q: I keep the books for a family business. What does Anthropic's Small Business plugin have for the money side?**

A: Finance is the plugin's largest group, with 12 skills: ap-processor, cash-flow-snapshot, close-month, invoice-chase, month-end-prep, pay-the-bills, payroll-prep, plan-payroll, report-builder, report-pack, tax-prep and tax-season-organizer. You can ask in everyday language instead of calling a skill by name. Example requests in the plugin's README include "Can I make payroll?", "Cash forecast", "Close the books" and "1099s". The README also warns that the plugin does not provide financial or tax advice, and that outputs should be reviewed by you and, where appropriate, a qualified professional before use.